The qualification criteria template in the speed-to-lead skill of Anthropic's Small Business plugin records a Built date with deal and customer counts, an Updated line, and four sections:

```
## Qualification criteria — <owner or business>
Built:   <date>  ·  From: <n> closed-won deals, <n> customers
Updated: <date> — <what changed>

Takes on:
  Services:  <list>
  Customer:  <type and size>
  Geography: <radius or area>
  Deal size: <floor, if any>

Does not take on:
  <list — this matters as much as the positive criteria>

Hot signals, beyond the defaults:
  <owner-specific — e.g. "any mention of the Riverside district">

Refer out to:
  <names or firms for common out-of-scope requests>
```

According to the skill, the "does not take on" and "refer out" sections do most of the work, because they turn a dead-end inquiry into a thirty-second answer that builds reputation.